A technology journalist in Warsaw is compiling a timeline of early European products built on large language models and asks which local company moved first. One entry is Tidio, a customer service platform for e-commerce whose local market is Poland. According to Anthropic's customer story, in mid-2023 Tidio became the second company worldwide to release a Claude-powered conversational AI product. That product is Lyro, an AI agent that handles customer interactions across multiple channels, including live chat and email. The story also says Claude's capabilities have helped Tidio stand out significantly in Poland. The journalist should attribute the "second worldwide" ranking to Anthropic's story and date it to mid-2023.